Naming a profile that was never created does not always stop an API request from the latest version of the Claude Platform `ant` CLI. Assuming no key or token is piped in, the outcome depends on how the name was supplied. A missing profile given through `ANTHROPIC_PROFILE` makes requests fail only when neither `ANTHROPIC_API_KEY` nor `ANTHROPIC_AUTH_TOKEN` is set. Those variables offer no rescue when the nonexistent name is passed with `--profile`.